# Troubleshooting: The Freeform Runner Warns About an Empty System Prompt

**Applies to:** the Freeform ("Build Your Own") breakout in Anthropic's `agent-sdk-workshop` repository.

**Symptom.** From the repo root, which is where the command is meant to be run, you start the breakout:

```bash
./workshop breakout freeform
```

The runner responds with a warning that your system prompt is empty.

**Cause.** Nothing is broken. The workshop's other breakouts come pre-configured, with tools selected, a prompt written and mock data supplied. Freeform is deliberately left with nothing pre-selected. Its `config.py` holds only commented-out stubs and an empty system prompt, and the runner is reporting that unconfigured state. The warning is the signal that it is time to edit the file.

**Fix.**

1. Open the Freeform breakout's `config.py`.
2. Uncomment one tool category, meaning one of the workshop's named groups of tools.
3. Replace the empty system prompt with your own text. Three sentences are enough for a first run.
4. Run `./workshop breakout freeform` again from the repo root.

**If you do not know what to write.** Open the configs of the other breakouts and read how they are put together. They are worth mining for patterns, and their system prompts are the most useful part to study. Because those breakouts ship with finished prompts, they show what a filled-in version of the field that Freeform leaves empty looks like.